# Timeline: the life of two tools in one support conversation

This trace follows a support bot on `claude-opus-5-6` that uses mid-conversation tool changes, a beta feature of the Claude Messages API, with the `inline-tools-2026-09-15` header. The `tools` array declares `search_faq` normally and declares `issue_refund` with `defer_loading: true`. The array is identical in every request, because `tools` leads the cached prefix and editing it would invalidate the prompt cache for the entire conversation.

| Step | Appended system message block | `search_faq` | `issue_refund` |
| --- | --- | --- | --- |
| Start | None | Offered | Withheld |
| Order is confirmed | `tool_addition` for `issue_refund` | Offered | Offered |
| Refund service goes down | `tool_removal` for `issue_refund` | Offered | Withdrawn |
| Service recovers | `tool_addition` for `issue_refund` | Offered | Offered |

At the start, any declared tool is available to the model by default. The `defer_loading: true` setting is the exception: it holds a tool back until a `tool_addition` block surfaces it. The message for the second row is:

```json
{
  "role": "system",
  "content": [
    {
      "type": "tool_addition",
      "tool": {"type": "tool_reference", "name": "issue_refund"}
    }
  ]
}
```

The last row sends the same kind of block for a different purpose. Besides surfacing a deferred tool, `tool_addition` brings back one that `tool_removal` took away.

This bot uses `tool_reference` because its tools are declared in `tools`. Had refunds come from an MCP connector server, the `tool` field would hold `mcp_tool_reference` with `server_name` and `name` to target one tool, or `mcp_toolset_reference` with `server_name` to target the whole toolset.